**Code review: porting a Managed Agents helper across SDKs**

A pull request ports a Python helper for the beta Managed Agents API to three other Anthropic SDKs. The Python original reaches agents and sessions like this:

```python
agents = client.beta.agents
sessions = client.beta.sessions
```

The author pasted the expression `client.beta.agents` unchanged into the Java, Go and PHP ports.

**Comment on the Java port.** The pasted form is right for Python, TypeScript and Ruby, which all use `client.beta.agents` and `client.beta.sessions`. Java goes through method calls, so both steps need parentheses:

```java
client.beta().agents()
```

The related Java classes are named `BetaManagedAgents*`, meaning that they start with that prefix. If a Rust port follows, it takes the same `client.beta().agents()` form and has `BetaManagedAgents*` types.

**Comment on the Go port.** The Go SDK uses capitalized names with no call parentheses on the path:

```go
client.Beta.Agents
```

Event types in Go carry the `BetaManagedAgents*` naming.

**Comment on the PHP port.** PHP needs its own variable and arrow syntax:

```php
$client->beta->agents
```

Its params are the things named `BetaManagedAgents*`.

**Reply to the author's question about C#.** The Anthropic C# SDK is delivered as a NuGet package, and its beta Managed Agents types are named `BetaManagedAgents*`. Take the class names and method signatures from the C# SDK itself when that port is written.

Changes requested: correct the three entry points, then check each method signature against the SDK for that language.